At a recruiting agency, a developer wrote a Zoom handler that updates the candidate database, sends an email and only then replies to Zoom. Now some interviews are being recorded in the database twice.

The webhooks runbook of the Zoom plugin, in Anthropic's knowledge-work-plugins repository, recommends a different processing pattern in three parts. Respond with HTTP 200 quickly. Process business logic asynchronously. Make handlers idempotent for retries, meaning that handling the same event again is safe.

For this developer, that means sending the 200 response first and moving the database update and email into work that runs afterward. It also means writing that work so a repeated event doesn't create a second record. The runbook's decision tree explains why both matter: it traces duplicate events to missing idempotency or delayed responses.